Fatima's team shipped an admin page where customers enter trusted issuer URLs for their inventory product, but they haven't built the one-click approval flow. She wonders whether she can still test automatic sign-in from Claude.

She can. Express admin setup is optional in Enterprise Managed Auth (Claude Team and Enterprise plans). Without it, she registers the issuer URL by hand in her test workspace, meaning a customer tenant in her own product. The issuer is the party that signs the identity assertions her authorization server accepts.

For **Claude-issued** assertions, she opens the connector's auto-connect setup in Claude, copies the **Issuer URL** it shows, and registers that URL in the test workspace. If her product uses tenant IDs, she also enters the workspace's ID in **Tenant ID** in the setup. Then she clicks **Test connection** under **Connection status**.